Responses produced under forced tool use in the Claude API (`tool_choice` type `tool` or `any`, on an accepting model such as Claude Opus 5) begin with the `tool_use` block that holds the call. Claude writes no explanation ahead of it, and a request for one changes nothing. Anthropic's testing suggests that the missing explanation doesn't reduce performance. Thinking is skipped as well, so the response contains no `thinking` block.